Lower per-question cost than raw-document search, with provenance on every fact, is what the claude-quickstarts README claims for one of Anthropic's Claude Managed Agents examples. The claim concerns analysts who ask repeated questions about a deal room: the answers come from a knowledge wiki that was distilled once from the documents. The project that demonstrates this approach is the Managed Agents: Knowledge Wiki quickstart.